**Timeline of a Zoom Cobrowse Session, with Failure Points**

The Cobrowse 5-Minute Preflight Runbook, found in the partner-built Zoom plugin in anthropics/knowledge-work-plugins, recommends a sequence for bringing a customer and an agent into the same session. Each stage below is paired with the rule or failure that belongs to it.

**Groundwork: the backend signs tokens.** Cobrowse JWTs (JSON Web Tokens) are signed on the backend only. The SDK Secret stays server-side, and the SDK Key is what is used for the SDK token context.

**Step 1: the customer gets a customer JWT and starts the session.** The token needs the required claim names spelled exactly, such as `user_id`, with no custom aliases. When the names are wrong, the token is rejected before session logic runs.

**Step 2: the PIN is generated on the customer side.** It arrives through the customer SDK event `pincode_updated`.

**Step 3: the agent gets an agent JWT and joins with that PIN.** If the agent uses a PIN from some other source, the common symptom is `Pincode is not found` / error `30308`.

**Out of order.** Running the agent flow before the customer session is active often causes join failures, according to the runbook. A developer who sees a failed join can walk this timeline from the top and confirm that signing, claim names, PIN source and sequence each match the recommendation.